The developer of a podcast transcript search tool has just added her Google Cloud KMS key in the Claude Console. Before tying it to a workspace, she wants evidence that the setup works, and she has been rereading IAM policy in Google Cloud to convince herself.

Claude Platform has a check built in for customer-managed encryption keys (CMEK), the keys from your own cloud account that protect workspace data. In the **Encryption keys** list on the Data retention page, click **Verify** next to the key.

**Connected** appears when the check passes. **Connection failed** appears when it doesn't. One known cause of failure is a key that lacks the label `anthropic-org-<ORGANIZATION_UUID>` set to `true`, with the Anthropic organization ID in lowercase.

Verification comes before the attach step, and attaching a key to a workspace can't be undone.